**Q: Does backing out of the Enterprise Frontier Safeguards terms screen close the door for good? We aren't ready to sign this month.**

No, you can accept the terms later. On Claude Platform, leave the Enterprise Frontier Safeguards (EFS) terms in the Verification Portal by clicking **Finish without terms**. If that button isn't there, click **Cancel**.

Both buttons keep the use that you marked for each organization, such as **Internal use** or **Customer use**. What they don't do is create a new organization. If you picked a new one during setup, it won't be created on this path, because the portal usually creates it as you accept the terms. EFS, which is in beta, stays off until you accept the terms and set up a workspace.